# Advice column: "My customer already chose a region"

**Question.** I'm an Organization Admin on Claude Platform. A customer wants to hold their own Amazon S3 bucket for Enterprise Frontier Safeguards (EFS), and they emailed a region before I sent them anything. Can I open the Console and connect it?

**Answer.** Treat that region as provisional. A customer should choose after receiving two things from you: the supported AWS regions, and the check for an AWS organization policy that blocks Anthropic. Send both and ask them to confirm or change their choice. Had they been on Google Cloud Storage, you would send the supported Cloud Storage regions and the organization policies to check.

Use the same reply to collect the rest. You need a new bucket name, the confirmed region and their AWS account ID. A Google Cloud customer would give a project number and a project ID in place of the account ID.

While you wait, talk to your Anthropic account team. During the beta that conversation precedes attaching a customer's bucket or registering their key, because the attach can affect whether Transcripts and Safety Cases arrive in your organization's buckets, yours included.

Once the answers are in, and provided that the customer is onboarded with a user profile that Anthropic approved, open the Data retention page at https://platform.claude.com/data-controls/retention. Select **Organization** at the top, find **Storage destinations**, and follow **Connect storage**. In the dialog box, select **Use this storage destination exclusively for one of your customers** and pick their user profile. You get no second chance to add the profile, and without it other customers' data can end up in the bucket.